Append-only conversations add new turns without altering earlier ones, and Messages API code should work that way before switching to Claude Sonnet 5.6, which by default returns an error when content before a returned thinking block changes. First, check the code for edits to earlier turns. Next, replace each edit; instructions or tools, for example, can be changed without one. Then pin an MCP server's tool list if it can change. When a product such as the Claude Agent SDK manages the history, there might be nothing to change.